Streaming a single thread's events in Claude Managed Agents on Amazon Bedrock does not follow the pattern used for a whole session. A session streams from `/anthropic/v1/sessions/{session_id}/events/stream`, but the thread path has no `events` segment: `GET /anthropic/v1/sessions/{session_id}/threads/{thread_id}/stream`, named Stream Session Thread Events. The `events` segment does appear when listing, at `GET /anthropic/v1/sessions/{session_id}/threads/{thread_id}/events`, the List Session Thread Events call.